**Claude keeps opening enormous log files with the editor tool. Is there a size limit I can set?**

*Hi all! My agent uses the Claude API text editor tool to look around a repo, and a few files are huge. I'd love a cap.*

Add the optional `max_characters` field to the tool declaration. It caps the output of the `view` command. The value below is only an example:

```json
{"type": "text_editor_20250728", "name": "str_replace_based_edit_tool", "max_characters": 8000}
```

`view` is the tool's read command. Its inputs are `path` and an optional `view_range`. For a file your handler returns the contents, and for a directory it returns a listing, so implement both cases. Check that `path` resolves to a location inside your project root before reading, because the value is untrusted model output.